A regulatory affairs specialist reviewing a draft protocol has two questions. Would the main result hold up under different analysis choices? And how does the plan deal with testing several outcomes at once?

The draft follows Anthropic's clinical-trial-protocol skill (anthropics/life-sciences). For the first question, the skill lists four sensitivity analyses for the primary endpoint: per-protocol, complete case, alternative missing data methods and unadjusted.

The second question concerns multiplicity. A primary endpoint gets no multiplicity adjustment, but a trial with multiple primary endpoints must specify an adjustment method or a hierarchical testing order. The 2–5 secondary endpoints are analyzed in the Intent-to-Treat (ITT) population under one of three strategies: hierarchical testing in a specified order, Bonferroni/Holm adjustment, or no adjustment, in which case the analyses are exploratory. The specialist checks Section 9.4.3 to confirm that one of these strategies is stated.